Omar works in a very large repository. The script that fills the bar at the bottom of his Claude Code window does slow work before it prints, and during busy stretches he notices that some runs never finish, leaving their log entries half written.

This comes from how the Claude Code status line handles overlap. The status line is the bar that shows the stdout of the command configured under `statusLine`. When a new update trigger arrives, such as a fresh assistant message or a permission mode change, while the script is still running, Claude Code cancels the in-flight script. A slow script facing frequent triggers can be cut off repeatedly.

Omar should write the script on the assumption that any run may be cancelled partway through. A script that finishes quickly leaves less time for the next trigger to interrupt it.